The reseller program for the Claude Partner Network is an Anthropic program under which partner companies sell Claude to their own customers and hold the commercial relationship with them. Anthropic announced that the program was launching in two countries, Japan and Korea, with nine initial partners: five based in Japan and four in Korea. More partners and countries were to be added in the months after the announcement.